When a conversation with Claude Sonnet 4.5 or Claude Haiku 4.5 contains images, the tokens for those images are counted in the capacity numbers that the Claude API reports to the model. There is no need to treat the reported 200k-token total or the remaining count as text-only figures. Those numbers are the token budgets of context awareness, the feature by which these two models, and no others, track how much of the context window is left.